If a new Claude Desktop Code tab session has its prompt box in the middle of the window but no control for choosing where Claude runs, the fix is in the folder menu: move off the currently selected environment. Picking an SSH machine or WSL distribution by name from Environments > Other machines does it, and so does using Open a folder to choose a folder when you want to run on your own computer or in the cloud. Either route restores the hidden Runs on menu.